An `inference_hooks_circuit_breaker_tripped` activity from the Claude Compliance API (`GET /v1/compliance/activities`) describes a trip with three fields. `fail_mode` is the failure handling in effect: `"fail_open"` (requests proceed uninspected) or `"fail_closed"` (requests are rejected). `trigger_reason` is currently always `"webhook_error"`, meaning repeated failures of calls to the organization's Inference hooks endpoint. The optional `surface` names the product surface of the request whose failure tripped the breaker, such as `"claude-ai"` or `"claude-code"`.

```json
{
  "type": "inference_hooks_circuit_breaker_tripped",
  "fail_mode": "fail_open",
  "trigger_reason": "webhook_error",
  "surface": "claude-code"
}
```